A regulatory affairs specialist handed Claude a folder of protocols, papers and regulatory reviews for a trial forecast. Later he reads a prompt that names a document folder he has never seen, and he worries that some of his files were put somewhere else or lost.

In the Clinical Trial Forecast skill, which runs in Claude Science, the documents a person supplied are kept in one folder and listed in one index file:

```
sources/docs/
sources/INDEX.tsv
```

Any other document folder that a prompt names does not exist in the run, because a prompt's file layout can differ from the run's. The unfamiliar folder is therefore nothing he or a helper agent should search for. To confirm what the run holds, he opens sources/INDEX.tsv in the project folder, reads the list, and compares it with the files in sources/docs/.